Invezgo is a plugin listed in the Claude marketplace. It connects Claude to Indonesian stock market data from the Indonesia Stock Exchange, abbreviated IDX and also called Bursa Efek Indonesia or BEI. Its listing summarizes the market coverage as prices, broker summary, foreign flow, shareholders, financials and a screener. Alongside that exchange data, the plugin gives Claude access to the user's own Invezgo portfolio and watchlist.